The Hookify plugin for Claude includes four hooks, each of which runs at a particular moment. PreToolUse runs before a tool call, and PostToolUse runs after a tool call. Stop runs when Claude finishes responding. UserPromptSubmit runs when a prompt is submitted. Hookify itself is a Claude marketplace plugin for defining rules that warn about or block unwanted behaviors.